Cost and token counts are not always monotone in the effort setting, meaning they do not always move in one direction as effort goes from low to medium to high. A line through a model's results that is connected in x-value order zigzags in those cases. That is why the plotting guidance in the eval-audit-and-sweep skill, from Anthropic's "Picking the Right Model" workshop, has each model's sweep points connected by effort level instead.